**Q: Any Claude service partner aimed at financial institutions or e-commerce companies that want AI agents in production?**

One example is 10Clouds Financial Institutions, a Select-tier firm on the Claude marketplace's Service partners page. It describes itself as an enterprise AI company that helps financial institutions and e-commerce organizations deploy Claude-powered solutions in production. The company says it works through its proprietary AIConsole platform and a team of 100+ AI, banking and technology experts. According to its listing, these let enterprises launch AI agents, AI workflows and agentic commerce solutions at scale.